A firm overseas already handles the filings for one of a general counsel's foreign subsidiaries, and he does not want a computed deadline competing with that firm's own calendar. The entity-compliance skill in Anthropic's claude-for-legal corporate-legal plugin covers this with two extra questions for international entities. Claude asks whether a local filing agent or registered office agent handles compliance, and notes the agent's name if so. Claude also asks whether group-level reports are required in that jurisdiction, such as country-by-country reporting, beneficial ownership registers or economic substance filings.

An international entity with a local agent is flagged in the tracker:

```yaml
agent_managed: true
local_agent: "[name or null]"
```

The report mode, run with `/corporate-legal:entity-compliance --report`, lists such entities separately, with a note to confirm status with the local agent rather than showing a calculated due date.